Everything reached through `client.Beta` for Claude Managed Agents in the Anthropic C# SDK, including `client.Beta.Environments`, `client.Beta.Agents`, `client.Beta.Sessions` and `client.Beta.Vaults`, adds its own beta header to the request. The developer supplies only the call's parameters. The example starts a session from an existing `agent` and `environment` and contains no header code.

```csharp
var session = await client.Beta.Sessions.Create(new()
{
    Agent = agent.ID,
    EnvironmentID = environment.ID,
});
```